When a Claude Code user reopens a conversation with new system prompt wording and Claude seems to follow the old instructions, the cause is usually the recorded prompt. Claude Code, by default, saves the system prompt at a conversation's first request and keeps sending that version. Different text supplied on a later launch applies only after compaction, or in a fresh conversation. This affects any return through `--resume` or `--continue` with altered values for `--system-prompt`, `--system-prompt-file`, `--append-system-prompt` or `--append-system-prompt-file`, as long as recording is on.